A subscriber on a Pro, Max, Ultra, Team or Enterprise plan can give Claude a reusable set of house rules on claude.ai, such as a report-writing workflow, provided code execution is enabled. The subscriber packs the instructions and any supporting files into a zip file and uploads it. What gets uploaded this way is a custom Agent Skill.